When a pitch deck template's real layout differs from what a slide of that type typically contains, the template's actual structure is the one to follow. That rule qualifies the typical data requirements given for common slide types, such as market definition slides and market sizing or total addressable market (TAM) slides. Both the typical lists and the caution that a specific template may vary appear in the Content Mapping Reference of the pitch-deck skill, within Anthropic's Pitch Agent plugin in the anthropics/financial-services repository.